A poetry study site wants every answer to point at a whole stanza. Poems sent as ordinary text get divided at sentence boundaries, so references come back as fragments that ignore the stanza breaks.

The citations feature of the Claude API has a document type for this: the custom content document. The developer divides the poem beforehand and supplies one text block per stanza. The API applies no further chunking, so each block stays a single chunk, and a chunk is the smallest unit that Claude can cite. A reference therefore never covers less than one stanza. If the site later wants line-level references, it sends one block per line instead. All active models support citations through the Messages API, including `claude-opus-5-6`.

```json
{
  "type": "content",
  "content": [
    {"type": "text", "text": "Full text of stanza one"},
    {"type": "text", "text": "Full text of stanza two"}
  ]
}
```

That object is the `source` of a `document` block.